**Cost memo: should the ticket-routing job run on Claude Fable 5.1?**

The team has three workloads: ticket routing on a Claude Sonnet model at a higher effort level, a knowledge-base assistant on Claude Fable 5, and a monthly long-form report. On Claude Fable 5.1 the primary control for balancing intelligence, latency, and cost is effort. The levels are `low`, `medium`, `high`, `xhigh`, and `max`, with `high` as the default. We will take a baseline at `high` and measure the other four on our own evals.

*Ticket routing.* Claude Fable 5.1 at `low` belongs in this comparison. At that level it is often competitive with Claude Opus and Claude Sonnet models on cost per task, and it scores higher. Any job where a smaller model would run at a higher effort level deserves the same test.

*Knowledge-base assistant.* At `medium`, Claude Fable 5.1 gives roughly the results of Claude Fable 5 at lower cost, so stepping down is worthwhile if our evals show quality holding. `low` carries a specific risk here: Claude Fable 5.1 calls search and retrieval tools less often at that level and may answer from memory. The eval has to check whether a search took place.

*Monthly report.* Claude Fable 5.1's gains over Claude Fable 5 appear across effort levels and are largest at the higher ones, which argues for trying `xhigh` and `max`. At those two levels the model can think for longer before it writes a long deliverable. The request may take a long time or reach `max_tokens`, so we need to leave room for the output.